If a day holds 300 Claude Code records and the first response shows only 20 of them, the default page size of the Claude Code Analytics API is at work. Pages can be made larger, up to a ceiling of 1000 records, which would fit all 300 into one response. A day with more than 1000 records still needs several pages. The optional query parameter that changes the size on this Admin API endpoint is `limit`.